**One inserted path segment fixes a beta model listing**

Upgrading a model listing that carries a beta header takes a small edit in PHP, Ruby, TypeScript and Python: the arguments stay as they were, and `beta` is inserted between the client and `models`. This applies to the Claude SDKs for API version `2026-10-21`. In Python, for example:

```python
# Before
page = client.models.list(betas=[beta])
# After
page = client.beta.models.list(betas=[beta])
```

The results in the other three languages are `$client->beta->models->list(betas: [$beta])` for PHP, `client.beta.models.list(betas: [beta])` for Ruby, and `await client.beta.models.list({ betas: [beta] })` for TypeScript.